Checking a legal summary from Claude for accuracy involves two distinct tests. One compares the summary with the original document to see that its facts, legal concepts, and key points come through accurately; this is factual correctness. The other examines whether terms and mentions of statutes, case law, or regulations are right and meet legal standards, and that test is called legal precision.